Default routing and `fallbacks` lists, the two modes of the Claude API's server-side fallback beta, handle an incompatible model in different ways. Default routing (`fallbacks: "default"`) passes over it: it skips a model without async tools support, and it drops a model that would resize an image sent with `"oversized_image": "error"`. A list is stricter. When the request uses async tools, every listed model must support them. Images with that setting are checked up front against all listed models, and the error gives a target size that fits each one.